Adding system-role content partway through a Claude Managed Agents session on Amazon Bedrock (beta) appends a `role: "system"` turn to the session; the top-level system prompt is not replaced. This works only on models that accept mid-conversation system messages. Each Send Events request is limited to one such message, placed last and directly following the `user.message`, `user.tool_result` or `user.custom_tool_result` it goes with. In the response's `data` array, the sent message is reported as a `BetaManagedAgentsBedrockSystemMessageEvent`.